People may refer to a release as "1.5.0", but the Claude Enterprise Plugins API will not look a version up by that string, which is only its `manifest_version`. Put it in the `{version}` position of a path and the answer is `400`, because the `pluginver_` prefix is absent; the literal `latest` is exempt where an endpoint permits it. Supply a correctly prefixed value that does not identify a version of that plugin and the answer is `404`. Paths and `served_version_id` both expect the version's `id`.